**Which agents a Bedrock coordinator can spawn**

A Claude Managed Agents coordinator on Amazon Bedrock can spawn only agents that exist, are not archived and have no `multiagent` setting of their own, because the depth limit is 1. Between 1 and 20 distinct agents can be listed, and their names must differ regardless of letter case. A plain agent ID string selects the most recent version, `{"type":"agent","id","version"}` specifies a version, and a single `{"type":"self"}` lets the coordinator invoke itself recursively. In the beta `POST /anthropic/v1/agents` body, this list is the `agents` array:

```json
{"multiagent": {"type": "coordinator", "agents": ["<agent ID>"]}}
```